# Test plan for a new browser driver

These cases check a custom driver for Claude's browser use tool, built on the beta `BetaAbstractBrowserToolset20260801` class in the Python or TypeScript SDK. A member is one overridable browser action. Each case states what Claude should end up reading.

**Partial coverage.** Leave a member unimplemented and don't override `execute`. The member should go to the API marked disabled. Should Claude call it regardless, expect an error from the SDK and a run that keeps going. Repeat the case if `execute` is overridden later, because that changes which members are sent as disabled.

**Images.** Call `screenshot` and `zoom`. Each returns `BetaScreenshotResult` and should produce one image block.

**Navigation.** The `BetaBrowserNavigateResult` from `navigate` should appear as `Navigated to {url} — {title} (HTTP {status})`.

**Empty text.** Make `find` return an empty string and expect `(empty)`. The same applies to `read_page`, `get_page_text`, `read_console`, `read_network` and `javascript_exec`; non-empty strings arrive unchanged.

**Action lines.** Return one line from `left_click`. Expect a short confirmation such as `Clicked.`, then that line as its own text block.

**Dialogs and refusals.** Report five dismissed dialogs and two refused navigations at once. Outside the `browser_state` block, expect three dialog lines, a count covering the remaining two, and one URL-free line for both refusals. They are plain text because the API doesn't treat them as state changes.

**Odd URLs.** Report a tab URL containing a line break, one longer than 4,096 characters, and one with a password. The SDK should replace the break with a space, trim the ends and cut at 4,096 characters. It parses nothing, so the password reaches Claude, as do `data:` contents and `file:` paths. Download URLs and the URL from `navigate` get the same handling.